**Q: Does the 2026 State of AI Agents Report take a position on whether agents replace people's work, and how does it say to measure success?**

The report calls the question of whether AI primarily displaces work or elevates it one of the core questions about AI adoption. Its interpretation is that the survey data suggests organizations are seeing elevation, with agents handling execution while humans focus on judgment, relationships and learning. It argues that teams spending more time on strategy and skill-building become more valuable over time. On measurement, the report recommends designing agent deployments with that goal in mind and tracking not just task completion rates but whether people are working on progressively higher-leverage problems.